# Worked example: testing a manifest fix for the Claude Office add-in

An admin has deployed the Claude Office add-in through M365 Admin Center. A PowerPoint user reports that it is listed under "My Add-ins" but has no ribbon button. The steps below follow the debug command of Anthropic's claude-for-msft-365-install plugin.

**Diagnosis.** This symptom suggests that the manifest's `<Hosts>` may not include the app in question. The admin opens `manifest.xml` and reads both `<Hosts>` lists, the top-level one and the one under `<VersionOverrides>`. Suppose PowerPoint is missing from the second, and the admin adds it.

**Local test.** Testing through Admin Center would involve a cache wait of 24–72 hours, so the admin sideloads the edited file, pointing Office at the local manifest:

```bash
./scripts/sideload-addin.sh ~/path/to/manifest.xml
```

The centrally deployed copy doesn't interfere, because a locally sideloaded manifest wins over a centrally deployed one with the same `<Id>`. The test is confined to this user and this machine, and the tenant deployment stays untouched. After a full quit and reopen of PowerPoint, the admin checks for the button.

**Rollout.** An update can take up to 72 hours to reach users. If that delay is unacceptable, the admin can redeploy with a fresh `<Id>`, which the debug command calls the "nuclear option". The admin generates a UUID with `uuidgen` on macOS or Linux, or in PowerShell with:

```powershell
[guid]::NewGuid()
```

The new value replaces the text inside `<Id>` in `manifest.xml`, and the file is re-uploaded. Admin Center and every client are then forced to treat it as a brand-new add-in, under the 24-hour fresh-deploy SLA and usually much faster.